**Q: Why did Anthropic pitch computer use and Dispatch as a pair? I'm curious what the combination was supposed to get you.**

The pairing let Claude work on your computer on your behalf while you were away from it. Dispatch let you assign tasks from your phone, and computer use in Claude Cowork and Claude Code let Claude operate the machine's screen, mouse and keyboard. Anthropic gave three examples: creating a morning briefing while you're on the train; making changes in your IDE, running tests and putting up a PR (pull request); and keeping a 3D printing project moving according to your initial plan. Dispatch was later retired in Claude Cowork, as of an update on December 11, 2026.